`kubectl -n cma get pods` shows the sandbox pod of a session beside the dispatcher's pod on a Kubernetes install of self-hosted Claude Managed Agents. Ask the agent to run `hostname` and the reply matches the pod's name in the list. The pod goes away by default about 5 minutes after the agent's turn ends, so if it is missing, ask for `hostname` again. Such sessions start in the environment `default`, which the Helm charts create, where the quickstart uses `compose-sandbox`.

```bash
kubectl -n cma get pods
```